**Worked example: planning an upgrade of google-cloud-sdk from 0.1.0 to 1.2.0**

A team runs a service on version 0.1.0 of the google-cloud-sdk package from Anthropic's TypeScript SDK repository (anthropics/anthropic-sdk-typescript). They want message threads and are considering 1.2.0. Before changing the version number, they list each release that the upgrade crosses.

1. **0.2.0 (2026-10-20).** The package switched to the v1 endpoints, and the organization endpoint was added.
2. **1.0.0 (2026-10-21).** Support for the new API version 2026-10-21 arrived. The release notes listed this item both as a feature and as a breaking change.
3. **1.1.0 (2026-10-22).** API support for message threads was added.
4. **1.2.0 (2026-12-09).** Importing `package.json` from each package became supported.

The order leads to three conclusions. First, the feature that the team wants came in 1.1.0, one day after 1.0.0, so reaching message threads from 0.1.0 means passing through the breaking release. Second, 1.0.0 is the only one of these four releases that was marked as breaking, which makes API version 2026-10-21 the main item to test. Third, the move to the v1 endpoints in 0.2.0 is part of the same jump, even though it was listed as a feature and not as a breaking change.

One detail is easy to confuse. The string 2026-10-21 is both the release date of package version 1.0.0 and the name of the API version that the release added.

The team then chooses between 1.1.0 and 1.2.0. Message threads point to 1.1.0 as the minimum, and 1.2.0 is the release to pick if their code also imports `package.json` from a package.